The `cold-start-interview` skill, which sets up Anthropic's `legal-clinic` plugin for law school clinics (repository anthropics/claude-for-legal), lists four ethical and confidentiality preconditions and says "Do not skip this step." They are account tier and data-handling terms; client consent and disclosure practices for AI-assisted work; how privileged and confidential material is handled; and practice-area heightened-confidentiality considerations. All four are to be confirmed with the clinic's supervising attorney and the school's IT / ethics office before the professor interview starts and before any student uses the plugin on a real client matter.